**Q: So I'm sending messages through the Claude Messages API and keep getting a 503 with `storage_not_ready`. How long should I wait before I bother someone about it?**

Give it a minute first. On `POST /v1/messages`, `storage_not_ready` (HTTP 503) means the workspace's storage isn't ready, and the first step is to try again in a minute.

Ten minutes is the point at which to escalate. If the storage still isn't ready after 10 minutes, check its status under Storage destinations in the Claude Console, and then contact your Anthropic account team.

A different code, `storage_not_approved` (HTTP 400), means Anthropic has not approved keeping data in a customer-owned storage bucket, or has paused or withdrawn that approval.